While Claude was assembling a grant report in a Slack thread, Ingrid replied, "drop the appendix." She changed her mind a minute later and deleted the reply. The nonprofit director was surprised when the report arrived without its appendix.

Deleting a reply does not undo it in Claude Tag, which is Claude working inside Slack channels. Claude gets no notification of the deletion and keeps the version it already read. Removing the reply in Slack also doesn't remove it from the transcript of the session, the working run bound to that thread.

To get the appendix back, Ingrid posts a new reply in the same thread, such as "keep the appendix after all." A reply is how to walk back a message that Claude has already read. Deleting the thread's first message is a different case, because that closes the session.